**My office manager often answers inquiries herself. Am I right that the speed-to-lead skill is meant to stay out of those?**

Yes, that is the instruction. Anthropic's Small Business plugin tells Claude, in the speed-to-lead skill's gotchas file, to check the actual thread and not to treat the skill's own log as the record of what is unanswered. If anyone from the business has already replied, Claude leaves the inquiry alone and notes it in the digest, the summary of inquiries it gives the owner. The file's reasoning is that an automated reply arriving underneath a colleague's answer, say one sent twenty minutes earlier, looks disorganized to the prospect and undermines the person who handled it.